Projects that own an eval can check a preserved-thinking migration by comparing three conditions. Consider a Claude API chat product on Claude Haiku 5.5 that injects a per-turn reminder and later strips it, an edit that invalidates subsequent reasoning. The team compares its present harness, its present harness with `drop_block` (invalidated reasoning is dropped and the request proceeds), and its repaired harness with `drop_block`. These conditions are numbered Arm 1, Arm 2 and Arm 3, in that order, and the comparison is called the three-arm protocol.